**The Life of an Alert in a Monitoring Channel (claude-tag-oncall plugin for @Claude Tag in Slack)**

A monitoring channel is a team's standing Slack channel where its alerts land. The claude-tag-oncall plugin sets this sequence for Claude there.

1. **A post arrives.** Nobody needs to ask. Claude first judges whether the post is an alert or incident, and leaves ordinary chat alone.
2. **Sorting.** Claude dedups against a recent thread for the same alert, routing re-notifications and twin alerts to the live thread with a one-line pointer. It notes flapping alerts without chasing them and stands down if humans are already on the problem. Otherwise it runs the first pass.
3. **Work begins.** The alert gets a 👀 reaction.
4. **Progress.** Everything stays in the thread of the alert, or of the message that reported it, where one status message is edited in place. New replies are kept for major developments, findings, questions and blockers, with at most an hourly heartbeat.
5. **Data out of reach.** If nobody is around and Claude's agent connectors (admin-configured tool connections) don't reach the needed data, Claude tries once to raise the current oncall and the channel's most recently active person. Outside roughly 8am–6pm local, that person must have been active within the last hour. With no answer, the investigation continues read-only.
6. **A person is needed.** An escalation or decision goes in the alert's thread with the current oncall @-mentioned, never top-level and never broadcast.
7. **Close.** The `🏁 [Investigation complete]` post stays in the alert's thread. The 👀 is removed and replaced by 🏁 `checkered_flag`, by 🔁 `repeat` for a flapping close, or by the verdict a person still has to act on. The swap covers every relay deduped into that thread.